**I'm just starting on a Zoom integration with the Zoom plugin for Claude. Since I'll probably need the API, I assume `build-zoom-rest-api-app` is the skill to open first. Is that right?**

No. In the Zoom plugin from Anthropic's knowledge-work-plugins repository, `build-zoom-rest-api-app` describes itself as background reference for deterministic server-side Zoom automation and resource management. It names three skills to prefer before it: `plan-zoom-product`, `plan-zoom-integration` or `debug-zoom`. The intended order is to use one of those first and then route to `build-zoom-rest-api-app` when you need endpoint-level detail about the Zoom REST API.